# Briefing: the BLE link between Claude desktop apps and maker devices

**What it is.** Claude for macOS and Windows can connect Claude Cowork and Claude Code to maker devices over Bluetooth Low Energy (BLE). Anthropic's claude-desktop-buddy repository demonstrates the link, which it calls the bridge, with a desk pet built on an ESP32.

**Availability and support.** The BLE API works only while the desktop apps are in developer mode, which is turned on at **Help → Troubleshooting → Enable Developer Mode**. Its intended audience is makers and developers. Anthropic states that it "isn't an officially supported product feature."

**Where the example firmware handles the link.** Three files in `src/` share the job:

- `ble_bridge.cpp` provides the Nordic UART service, with transmit and receive (TX/RX) buffered line by line.
- `data.h` covers the wire protocol and parses the JSON.
- `xfer.h` is the receiving end of the folder push.

A maker building a different device needs none of this code, since `REFERENCE.md` documents the Nordic UART Service UUIDs, the JSON schemas and the folder push transport.

**How the pet shows the link's status.** Two of the pet's states reflect the connection. Closed eyes and slow breathing mark the `sleep` state, whose trigger is a bridge that is not connected. Blinking and looking around mark the `idle` state, which applies when the bridge is connected and nothing is urgent. After pairing, the bridge reconnects automatically whenever both sides are awake.